Halfway through a session, a grant-writing assistant starts labeling quotes with the wrong file. The user attached a funder's guidelines in the first message and two draft proposals in a later one. The developer's code restarts its file counter at every message.

That reset is the bug. With citations in the Claude API, each citation carries a `document_index`, which is 0-indexed over the list of all document content blocks in the request. The count runs across every message, so it does not begin again on a new turn. Here the guidelines are index 0, the first draft is 1 and the second draft is 2. To map a citation to its file, walk through the request's messages in order, collect each `document` block into one flat list, and look up `document_index` in that list.